**Which Claude features need `client.beta()` in the Java SDK?**

*I keep importing the wrong `MessageCreateParams`. Is there a quick list of what's beta and what isn't?*

In the Claude API Java SDK, three of the features you are likely to reach for go through the beta endpoint, `client.beta().messages()`: context editing, the MCP connector and task budgets. Their request types come from `com.anthropic.models.beta.messages`.

These are non-beta: user profiles, Agent Skills, cache diagnostics, generated files, the memory tool, programmatic tool calling, strict tool use, tool search and web search. Their message requests go through `client.messages()` with types from `com.anthropic.models.messages`.

Both packages define a class named `MessageCreateParams`, which explains your import trouble. Pick the one that matches the client path you call.